**Reading past the headline status**

The readiness check says `not_ready`, and a developer preparing a concert-venue seating agent begins guessing: restart Docker, download the release again, rewrite the settings. He is running self-hosted Claude Managed Agents on the development Docker Compose stack, and the answer in front of him already narrows the problem down.

A `not_ready` answer includes individual checks, each with a state. He looks for the check whose state is `failed`, because its name points to the cause:

- `upstream` failed: the Claude API rejected the Claude API key, which is set as `ANTHROPIC_API_KEY` in `.env`.
- `database` failed: the database rejected the server's login, or an open connection to it broke.

His answer shows `database` as `failed`, so he leaves the key alone and opens the server log with `docker compose logs -f cma-server`.